A point can lie exactly on a regression line and still be the one that the fit relies on most. One way to see this is to drag such a point toward the edge of a scatter plot and watch a halo around it get larger, although the point is not off the line at all. That halo comes from the influence toggle in Claude Academy's example, where Claude builds an interactive regression canvas in a Claude.ai chat.